# Choosing a credential for the Anthropic Terraform provider

The right credential for the Anthropic Terraform provider on the Claude API depends on who starts the run.

**A pipeline or other automation starts it.** Use Workload Identity Federation, in which the job trades an identity token from its identity provider for an Anthropic access token. The job selects a federation profile through the `ANTHROPIC_PROFILE` variable.

**You start it at a terminal.** Use a profile created by `ant auth login`. Every login turns its own profile into the active one, so the provider picks it up and you export nothing.

**You are an organization admin creating organization resources by hand.** Sign in with the admin scope:

```bash
ant auth login --profile admin --scope org:admin
```

After this command, `admin` is the active profile, and Terraform can create workspaces, service accounts, federation issuers and federation rules. When that work is finished, return to your ordinary profile:

```bash
ant profile activate default
```

**The configuration must always run as one particular profile.** Set `profile` in the provider block. A block with that argument disregards all other credentials in the environment.

One check applies to both the pipeline and terminal cases. When the provider block has no `profile` argument, an exported `ANTHROPIC_API_KEY` or `ANTHROPIC_AUTH_TOKEN` takes priority over a profile, and the provider gives no warning that this happened. Unset those variables in the job or shell before running Terraform with either kind of profile.